A security manager at a logistics firm has spent fifteen years protecting servers, laptops and user accounts. Now the operations team wants to deploy software that acts on its own across internal systems, and she is asked whether the existing playbook covers it or whether a different approach is needed.

Anthropic's guide "Zero Trust for AI Agents" takes a position on this in its closing section, titled "From principles to practice". It argues that AI agents face unique threats, which are different from the threats of traditional IT. The guide names Zero Trust as the framework for addressing them, and describes that approach as verifying each action an agent takes, granting only the permissions it needs, and containing the damage if a compromise happens. On the guide's argument, she should not assume that the threats she knows from conventional IT are the whole picture for agents.